# Code intelligence plugins and their language servers

A code intelligence plugin connects Claude Code to a language server, the program that supplies the diagnostics Claude sees about your code. The language server binary is something you install separately from the plugin. Claude Code spawns it by command name from your `PATH`. Three kinds of problems can follow an install.

## The server doesn't start

Claude Code reports this failure in two places. The **Errors** tab of the `/plugin` panel shows it with a reason, such as `Executable not found in $PATH: "<binary>"`. A session started with `claude --debug` logs it as `LSP server <name> failed to start: <reason>`.

The fix has three parts. Install the binary, confirm that it is on the `PATH` of the terminal you start `claude` from, and start a new session. A check for a TypeScript server looks like this:

```shell
which typescript-language-server
```

## The server uses too much memory

Language servers such as `rust-analyzer` and `pyright` index the whole project. When the memory use is too high, turn the plugin off from inside a session and rely on Claude's built-in search tools:

```text
/plugin disable <plugin>
```

## The server reports errors that aren't real

In a monorepo, a language server that isn't configured for the workspace can flag imports of internal packages as unresolved. These are false positives. Claude Code has nothing to fix on its side, and the diagnostics don't stop Claude from editing code.